# On-call runbook: an ECS task is refused by the Claude API token endpoint

Use this runbook when an ECS task authenticates to the Claude API through Workload Identity Federation (WIF) on the AWS STS path, meaning that it exchanges an AWS-signed token from `GetWebIdentityToken` for a Claude API access token. The aim is to repeat the exchange directly and inspect the response.

**1. Mint a token inside the workload.** The AWS CLI stores a JSON Web Token (JWT) in a shell variable.

```bash
JWT=$(aws sts get-web-identity-token \
  --region us-east-1 \
  --audience "https://api.anthropic.com" \
  --signing-algorithm RS256 \
  --duration-seconds 300 \
  --query WebIdentityToken --output text)
```

**2. Post it as JSON.** Replace the placeholder IDs with the ones the task uses.

```bash
curl -sS https://api.anthropic.com/v1/oauth/token \
  -H "content-type: application/json" \
  -d @- <<JSON
{
  "grant_type": "urn:ietf:params:oauth:grant-type:jwt-bearer",
  "assertion": "$JWT",
  "federation_rule_id": "fdrl_...",
  "organization_id": "00000000-0000-0000-0000-000000000000",
  "service_account_id": "svac_...",
  "workspace_id": "wrkspc_..."
}
JSON
```

**3. Read the reply.** An `access_token` that begins with `sk-ant-oat01-`, together with `expires_in` in seconds, means the exchange succeeded. A `401` `authentication_error` with the message `Authentication failed` does not explain the cause.

**4. Look up the deny reason.** The Claude Console records it on the authentication history page: `https://platform.claude.com/keys/workload-identity?tab=history`.

**5. Compare the issuer URLs.** On the AWS side, the most common cause is an `iss` mismatch. The federation issuer registered with Anthropic has an `issuer_url`, and the AWS account's STS issuer URL has to equal it exactly. The account's value appears in the AWS console under **IAM > Account settings**, in the **Get Token Issuer URL** field.